Dmitri is writing a small HTTP wrapper for an internal admin tool. It needs to fetch one Claude Tag network rule at a time, and he is deciding which version and beta headers his function should be able to send.

For the Claude API's beta Get Bundle Domain endpoint (`GET /v1/organizations/claude_tag/bundles/{bundle_id}/domains/{domain_id}`), which returns a single Bundle Domain, meaning a network rule of a Bundle, two headers are listed and both are marked optional. `anthropic-version` is a string. `anthropic-beta` is an array of AnthropicBeta values.

The example request for the endpoint sends both:

```
anthropic-version: 2026-10-21
anthropic-beta: experimental-claude-tag-2026-10-21
```

Dmitri can copy those two values into his wrapper to match the example call, modeling the version as one string and the beta header as a list.